Tomás maintains a documentation site and uses a git-sourced Claude Code plugin listed as `formatter@my-marketplace`. Where he expects a version, `claude plugin list` prints `unknown`, which can mean that Claude Code couldn't read the commit it uses as the plugin's version.

Four shell commands fix it, in this order, with his own `name@marketplace` in place of the example:

```shell
claude update
claude plugin marketplace update my-marketplace
claude plugin update formatter@my-marketplace
claude plugin list
```

The first brings Claude Code to v2.1.302 or later, which clones in a format it can read the commit from. The second refreshes Claude Code's copy of the marketplace (the plugin catalog), which holds the commit for plugins inside the marketplace repository. The third rewrites the plugin's recorded version. In the last command's output, the `Version:` line should show a value such as a 12-character commit ID. Each plugin update changes one scope's block only.